**Q: What's the exact callable name for a tool from an MCP server bundled in a Claude Code plugin?**

The name includes both the plugin name and the server key:

```
mcp__plugin_<plugin-name>_<server-name>__<tool-name>
```

Any character outside `A-Z`, `a-z`, `0-9`, `_`, and `-` is replaced with `_`, so hyphens in your names are kept. Suppose a plugin named `my-plugin` bundles an MCP (Model Context Protocol) server under the key `database-tools`, and that server has a `query` tool. Claude Code makes it callable as:

```
mcp__plugin_my-plugin_database-tools__query
```

Watch the underscores: two follow `mcp`, one follows `plugin`, one separates the plugin name from the server name, and two come before the tool name.